**Is there a way to get local delivery, like groceries or a gift, through Claude?**

Yes, Glovo has a listing in the Claude marketplace on claude.com, under plugins. The listing carries the tagline "Anything delivered in minutes" and an "Add to Claude" button, which opens in a new tab. According to the listing, Glovo in Claude helps you find anything you need in your city and have it delivered to wherever you are within minutes. That speed is the listing's own claim about the service. Gifts and supermarkets both appear among the examples it gives of what you can ask for.